**Should my system prompt tell Claude to cite its sources?**

*With older setups I wrote long instructions like "add a footnote for each claim." I now send `search_result` blocks through the Messages API, some from tools and some inline.*

You can drop those instructions. On models that support search results, such as `claude-opus-5-6`, Claude attaches citations automatically whenever it uses information from a `search_result` block. That holds for blocks returned in a tool result and for blocks placed directly in a user message. The condition is that citations are enabled: they are off by default, so each block needs `"citations": {"enabled": true}`, with the same setting across all search results in the request. One exception to watch: a prompt that asks for only JSON might produce few or no citations.